**Odd: our key has just `write:project_tags`, but the update response listed tags we never sent. Is that a bug?**

That is expected behavior in the Claude Admin API's project tags beta. Whenever a request sets or removes tags on a project, the response carries all of that project's tags, including the ones your request didn't touch. The call in question is Update Project Tags:

```
POST https://api.anthropic.com/v1/organizations/apps/projects/{claude_project_id}/tags
```

So restricting an Admin API key to the `write:project_tags` scope doesn't keep a project's tags out of its view. Whoever holds that key sees the project's complete set of tags each time they set or remove one.